Omitting `time_bucket_width` from a request to `GET /v1/organizations/analytics/usage` that has `group_by[]=model` yields exactly one row per model, covering the full date range. This endpoint of Claude Platform's Usage and Cost Analytics API offers further grouping dimensions, including `context_window`, `service_tier`, `workspace_id` and `api_key_id`. A Claude Enterprise organization cannot use three of those splits, namely the ones by service tier, workspace and API key.